**Q: I filled in the name and description at the top of my SKILL.md. Is that enough, or does something go underneath?**

Something has to go underneath. The YAML frontmatter with `name` and `description` is one of two parts that a custom Claude skill's `SKILL.md` must include. The other part is the instructions, written in markdown, and they should cover:

- clear guidance for Claude,
- examples of usage,
- any constraints or rules.

For a brand guidelines skill, that could mean guidance on colors and typography, a sample request showing the skill in use, and the rules that always apply.

On length, the recommendation is to keep the instructions under 5,000 tokens. That figure is stated as a recommendation, whereas including the instructions is a requirement.